**The sandbox `allowedDomains` list and WebFetch**

`allowedDomains` is a domain list that belongs to the Claude Code sandbox, and it doesn't approve fetches made by the WebFetch tool. Putting a domain on it leaves WebFetch permission prompts for that domain in place. To end those prompts, add a WebFetch allow rule to a settings file:

```json
{
  "permissions": {
    "allow": ["WebFetch(domain:example.com)"]
  }
}
```